`self-hosted-2026-12-01` is the beta that a request names when adding a `wag` credential for workload authorization grants in self-hosted Claude Managed Agents:

```bash
-H "anthropic-beta: managed-agents-2026-04-01,self-hosted-2026-12-01"
```

Releases at 0.17 or earlier refuse this beta on environment and skill requests. When rolling back to one of those releases, have clients stop sending it.